`--issue` is the first-issuance mode of the `/legal-hold` skill in Anthropic's `litigation-legal` plugin. It tells Claude to capture the scope, the custodians (named people likely to hold responsive material), the date range and the systems, then draft `legal-hold-v1.docx`. Claude also updates the `legal_hold` fields in the matter log, appends a history entry, and sets `next_refresh`, which defaults to six months out. The mode is required when `legal_hold.issued == false` and the matter is active or reasonably anticipated.